Daniel advises two unrelated families with the same surname. While preparing one family's estate review, he fears a background lookup will quietly pick the wrong one.

The estate-and-tax-brief skill in Anthropic's Claude for Financial Advisors plugin keeps that decision away from the lookup. Its data reads run as `claude-for-financial-advisors:source-extract` subagents, and such a subagent never resolves which household it is looking at. When the identity doesn't line up, it returns `IDENTITY MISMATCH` along with candidates. The skill tells Claude to put those candidates to the advisor and to re-dispatch that one read only after the advisor confirms the correct household. So Daniel would see the candidates, choose, and only then would the affected read go out again. Of all the statuses a read can return, `IDENTITY MISMATCH` is the only one for which sending the same read again is right.